**Design note: the life of a per-user vault in Claude Managed Agents (PHP)**

This note describes an application that lets each of its users connect their own Slack account to an agent. It relies on vaults, which in Managed Agents hold the credentials for MCP servers, and on the beta namespace of the PHP SDK.

**Creation.** When a user connects, the application calls `$client->beta->vaults->create(displayName: 'Alice', metadata: ['external_user_id' => 'usr_abc123'])`. The `external_user_id` value is the application's own identifier for that person. The application saves the resulting `vlt_` ID.

**Population.** The user's OAuth tokens are stored with `$client->beta->vaults->credentials->create`, using an `auth` array of type `mcp_oauth` whose `mcp_server_url` is `https://mcp.slack.com/mcp`. The array also carries `access_token`, `expires_at` and a `refresh` block. The application keeps the credential's ID, since rotation needs it.

**Use.** One agent declares the Slack MCP server without any auth. Each session then attaches the vault of the relevant user through `vaultIDs: [$vault->id]` in `$client->beta->sessions->create`.

**Rotation.** After a token refresh, the application updates the existing credential. The first argument identifies the credential, and `type` is repeated in `auth` together with the new access token, expiry and refresh token.

```php
$client->beta->vaults->credentials->update(
    $credential->id,
    vaultID: $vault->id,
    auth: [
        'type' => 'mcp_oauth',
        'access_token' => 'xoxp-new-...',
        'expires_at' => '2026-05-15T00:00:00Z',
        'refresh' => ['refresh_token' => 'xoxe-1-new-...'],
    ],
);
```

**Retirement.** When the user disconnects, the application archives that user's vault by passing its ID:

```php
$client->beta->vaults->archive($vault->id);
```